**Is it safe to put a secret in the system prompt if no Safety Case ever fires?**

Our platform runs on Claude Platform with Enterprise Frontier Safeguards (EFS). One customer holds their own bucket and sends requests through us. Their traffic is unlikely to produce a Safety Case, so I figured a secret in our system prompt stays hidden. Fair?

**Answer:** Don't rely on that. A customer who both holds the EFS bucket and sends requests might infer the text you add to those requests, and this can happen without any Safety Case. The exposure covers your system prompt, your tool definitions, and tool results. Leave secrets out of all three, and out of any other text you add to that customer's requests.